Darnell, an assistant controller, tracks the monthly close on a whiteboard and a colored spreadsheet. People ask him all day which step comes next, what is waiting on what, and whether the bank reconciliation is finished.

For coordinating this work, the Finance plugin in Claude Cowork includes the `/close-management` skill. It manages the month-end close process with task sequencing, dependencies and status tracking, which are the three things Darnell currently keeps up by hand. It differs from `/journal-entry`, another skill in the same plugin, which prepares entries with debits, credits and supporting documentation. To use it, Darnell adds the Finance plugin and opens `/close-management` in Claude. Where an admin manages plugins, Finance may not be available to him yet. Like other plugin skills, `/close-management` is a starting point that he can customize with his own practices and expertise.